# Code review: a release script for a Claude Enterprise Plugin

A teammate submitted this shell step to publish a new Plugin version through the Claude API's Create Plugin Version endpoint. The endpoint is in the Plugins API, which is limited to Claude Enterprise organizations (not Claude Platform (Claude Console) organizations, and not organizations with HIPAA readiness enabled).

```bash
PLUGIN_ID=pluginver_01KaZmQpRsTuVwXyZ2b4c6d8
curl https://api.anthropic.com/v1/organizations/plugins/$PLUGIN_ID/versions \
    -H 'Content-Type: multipart/form-data' \
    -H "Authorization: Bearer $ANTHROPIC_API_KEY" \
    -F 'files=@/path/to/file'
```

**Comment 1: wrong kind of ID.** The value in `PLUGIN_ID` looks copied from the `id` field of an earlier response. That field identifies a version, as its `pluginver_` prefix shows. The path needs the Plugin's ID, which the response reports as `plugin_id` and which starts with `plugin_`.

**Comment 2: no version header.** Leaving out `anthropic-beta: ce-plugins-2026-09-01` is fine, because that header is accepted but optional. Without it, however, the request must send `anthropic-version`. This script sends neither, so add `anthropic-version: 2026-10-21`.

**Comment 3: part name.** The part is called `files`, and a part with that name is not read. Rename it to `files[]`.

**Comment 4: no change needed.** The bearer header is correct, provided that the variable holds an Admin API key with the `write:plugins` scope.

The revised step:

```bash
PLUGIN_ID=plugin_01JyHfbRkZvD1gW7oTqXc3Ne
curl https://api.anthropic.com/v1/organizations/plugins/$PLUGIN_ID/versions \
    -H 'Content-Type: multipart/form-data' \
    -H 'anthropic-version: 2026-10-21' \
    -H "Authorization: Bearer $ANTHROPIC_API_KEY" \
    -F 'files[]=@/path/to/file'
```